**How to turn gaps in an inquiry into questions the customer can answer**

These steps follow customer-inquiry-intake, a skill in Anthropic's Claude for Manufacturing plugin.

1. **Decide whether the field is missing or ambiguous.** A missing field was never stated by anyone. It needs a question to the customer, the customer resolves it, and it takes a reply. An ambiguous field has two sources in disagreement. It needs a decision, usually the estimator's, which is made in-house, sometimes after asking, and often within minutes.

2. **Write a full row in the missing register.** Record the line, the field, why it matters and where it should have come from. The last two make the row actionable. The skill calls "Packaging not stated" a complaint and contrasts it with this version: *"Packaging not stated — anodized parts ship with interleaving and that is unpriced if we do not know; it should have been on the customer's terms page"*. By the skill's account, a question in that form answers itself half the time.

3. **Check the drawing revision.** If it appears on neither the drawing nor the RFQ (request for quote), add a missing row, since the quote must state which revision it is priced to. If the customer mentions that a change is coming, add another missing row that logs a risk to the quoted revision and cites the customer's words. Both belong in the questions.

4. **Draft an email.** The skill tells Claude to write text the estimator can actually send, ordered as a person would ask, with enough context that the customer can answer without opening the file again. A bulleted list of field names would only be a to-do list for the estimator. Getting the answer back today is the metric the chain ships against.